Tomás, a technical writer at a streaming service, has been handed a pile of notes about the company's data: query snippets, term lists, known errors. He has to decide how to order them in a skill that gives Claude company context.

The generated skill template in the data-context-extractor skill, from the data plugin in Anthropic's anthropics/knowledge-work-plugins repository, supplies an outline. Its sections run in this order:

1. SQL Dialect
2. Entity Disambiguation
3. Business Terminology
4. Standard Filters
5. Key Metrics
6. Data Freshness
7. Knowledge Base Navigation
8. Common Query Patterns
9. Troubleshooting

Tomás can sort his notes against that list. Term lists belong under Business Terminology, reusable query snippets under Common Query Patterns, and known errors under Troubleshooting, which comes last. The template's notes also say that unused sections should be removed.